The `score` field in the Claude Cookbook "Tool evaluation" notebook (September 10, 2025, Python, `claude-sonnet-4-6`) grades each task by exact string match. It compares `response`, the text extracted from the agent's `<response>` tags, with `task["response"]`, the expected answer from the evaluation file:

```python
"score": int(response == task["response"]),
```

A task scores 1 only when the two strings are equal, and 0 otherwise.